**Getting more structure from a basic summary prompt**

A bare instruction to summarize a legal document gives output with no standard form, which is harder to read and harder to trust. One remedy is to show Claude what a good result looks like: add three sample documents to the prompt, each followed by its summary. The Claude Cookbook's "Summarization with Claude" guide, dated August 7, 2024, does this with `claude-sonnet-5-5` on a sublease agreement and obtains a summary organized into sections. The name for the approach is few-shot or multi-shot learning, and the guide labels this step Multi-Shot Basic Summarization.